A consultant moves between a client's office and a hotel, and in both places her SSH remote session in Claude Desktop fails while her laptop downloads what the session needs. The two error cards differ, and so do the causes.

At the office she sees `Check your proxy or firewall settings, or ask your IT team to allow <address>`, with the code `[DOWNLOAD_BLOCKED]`. A proxy, a firewall, or the download server refused the download, for example with HTTP `403` or `407` or a certificate error.

At the hotel the card reads `Sign in to your network or ask your IT team to allow <address>`, with the code `[DOWNLOAD_GOT_WEB_PAGE]`. A web page came back in place of the download, such as the network's sign-in page or a proxy's block page. She hasn't yet signed in to the hotel network, so she does that first.